Claude Platform on AWS has wider OpenTelemetry coverage than the two Bedrock platforms. It supports tracing of both the Messages API and Managed Agents. Amazon Bedrock lists OpenTelemetry support for the Messages API only, and Amazon Bedrock (bedrock-runtime) does the same. On all three AWS offerings, the supported APIs can be traced on all models. A trace, in OpenTelemetry terms, is the full record of one request through a system.